# Troubleshooting: One Claude Enterprise Group Keeps Needing a Higher Cap

**Symptom.** The same group's spend cap, its ceiling on spend, has been raised more than once.

**Possible causes.** Repeated raises have two explanations. Usage may be growing. Alternatively, the cap may have been set below what members really need, in which case it blocks real work and does nothing to reduce the underlying spend.

**Diagnosis.** Analytics chat takes ad-hoc questions in plain language and fits a one-off check that doesn't call for a report. Asking "who spent the most this month, and on which model?" is a quick way to start working out which cause applies.

**Fix when usage is the symptom.** Adjust the settings. Caps define the ceiling, but the speed of approach comes from the model default and effort level, organization instructions, customizations such as skills and Projects, and members' habits with agentic work, in which Claude takes many steps on its own.

Organization instructions are useful here because they reach members inside the conversation, at the moment the cost is incurred, and nobody has to go looking for a document. Instructions that can help ask Claude to give the short version of an answer unless the member wants more, to work from the files the task needs and not everything attached, and to save the highest effort for work that requires it. They are soft steering that can shape output. They do not enforce a hard limit.

**Fix when the cap is the problem.** Re-base the cap to match what the group actually needs.